An alert in a podcast-editing assistant fires whenever the Claude API's cache diagnostics returns any miss reason, and the on-call engineer keeps getting paged for `previous_message_not_found`. She hunts for a prompt change and finds none.

Cache diagnostics is the opt-in, server-side comparison of consecutive requests, offered on some platforms only. Two of its results report no divergence at all: `previous_message_not_found` and `unavailable` both mean that no comparison was made. For `previous_message_not_found`, the typical causes are that the previous request left out the `diagnostics` object, ran in another workspace, or is too old.

Her fix is to send `diagnostics` on every request, with `previous_message_id: null` on the first and the previous response's `id` after that. The alert should exclude those two values and fire when `diagnostics.cache_miss_reason.type` names model, system, tools, or message history.